**Claude Fable 5 versus Claude Fable 5.1 for mid-conversation effort**

Send an effort-changing `system` message to Claude Fable 5 on the Claude API and the result is a 400 error: `output_config.effort requires a model that supports per-turn effort; this model does not`. Claude Fable 5.1 and 5.2 accept it. So do Claude Haiku 5.5, Claude Sonnet 5.5 and 5.6, Claude Opus 5, 5.5 and 5.6, and Claude Mythos 5.1 and 5.2. Those models make up the supported list for per-message effort, a beta feature, and a given platform may offer only some of them.